**Letting a provider handle compute and isolation**

Customers who prefer not to run compute and isolation for an agent's sandbox themselves can hand that work to a managed provider. Anthropic's May 19, 2026 announcement named four supported ones, Cloudflare, Daytona, Modal and Vercel, as starting points. Bringing any other sandbox client is also allowed. These are the options for self-hosted sandboxes, the Claude Managed Agents feature that moves tool execution to a customer-configured environment.